Flexible routing and US-only processing are the two options for where a Claude Messages API request is computed. Flexible routing lets inference happen in any available geography, aiming for the best performance and availability; this is the default value, `"global"`. Restricting inference to infrastructure in the US takes the value `"us"`. On Claude 4.6 and later models, the choice goes into the `POST /v1/messages` body as the `inference_geo` parameter, for example `inference_geo: "us"`.